**I prefer strict allowlists: known fields pass, everything else is discarded, blanks become empty strings. Does that suit the OCSF mapping for Claude Security posture activities?**

Both habits conflict with it. Under the OCSF (Open Cybersecurity Schema Framework) 1.6.0 mapping for Compliance API Security posture activities, every field without an OCSF attribute goes in the `unmapped` object under its Activity Feed name. That rule includes fields your handler doesn't recognize, so an unfamiliar field is kept rather than discarded. For example, `organization_id` becomes `unmapped.organization_id`. For blanks, when an activity field is absent or `null`, leave the OCSF attribute out of the event altogether. Writing an empty string or another placeholder doesn't follow the mapping.